Each connector row in the Claude Console carries a column named **Sign-up with Claude**. It tracks sign-up from your connector, the Signing in with Claude beta feature that offers **Continue with Claude** in a dialog box to people who add the connector. The column takes one of four values: **Test link only**, **In review**, **Live** or **Not approved**. Anthropic doesn't email the result of a connector review, so a developer reads it here. The rows are listed under **Connectors** on the OAuth app's **Settings** tab.